An editor at a gardening supplies shop, Mei has a long list of article ideas and time for only a few. She would rather choose by what people actually search for than by instinct, and she wants a clear brief for her writer.

Rampify, a plugin in the Claude marketplace, lets her plan content from real demand in four steps. First she researches keyword volumes for her market. Next she clusters the keywords by the page that should rank for them. She then weighs each need against what Google and its AI Overview already show. Finally she files a content spec, which lists what the page must cover and can serve as the writer's brief. Keyword volumes are data that Rampify buys, so looking them up uses her account's data credits.